The error handler in a radio network's plugin sync service had exactly two branches for an encryption key outage: blank fields on reads, and a `400` on writes. During a real outage a third kind of response arrived and crashed the job.

The service talks to the Plugins API of a Claude Enterprise organization that uses a customer-managed encryption key. While the key is unavailable, the usual signs are `null` in the five encrypted fields on reads and lists, and `400` with `cmek_key_disabled` or `cmek_key_network_blocked` on other calls. Any of the affected requests can also return `503`. That covers reads, lists, archive downloads, creates, version creates, served-version changes, and deletes.

The developer adds a `503` branch to every one of those calls, including the plain list. On uploads the branch checks `error_code`, because `registration_pending` is also a `503` and means the files were stored.